The `daily-production-report` skill in Anthropic's Claude for Manufacturing plugin appends any downtime record from the `breakdown-diagnosis` skill into its downtime log and its exceptions, with no transformation step. The record's contract governs how this is done. An ongoing outage has a null duration rather than zero. A safety flag leads with its `safety_reason`. An advisory cause is attributed as proposed rather than established, with its `technician_step` beside it, as in "proposed; technician step skipped".